A wedding caterer named Devon has an event agreement that three people must sign: the couple first, then the venue manager. The signatures also have to arrive before the date on which he orders supplies. He wants the document prepared and sent out with both conditions attached.

With the Lumin plugin from the Claude marketplace connected, Claude can cover each step. It can draft a contract, or it can generate a document from one of the user's Lumin templates. It can then send a signature request, the message asking people to sign, with a signing order and a due date. The signing order sets the sequence of signers, which puts the couple ahead of the venue manager. The due date carries Devon's deadline. He states the signers, their sequence and the date in his Claude chat.